**When Anthropic's product managers use Claude Cowork to write PRDs, do they just get a filled-in template?**

No. Anthropic's guide "How teams at Anthropic use Claude Cowork" says its product managers get PRDs (product requirements documents) written from real data and customer context, where generic templates would otherwise be the starting point. This depends on plugin stacking, meaning several Claude Cowork plugins running in the same session: productivity, data, sales and product. With those in place, Claude does three things for the draft. It pulls the usage numbers, it surfaces the customer feedback relevant to the document, and it writes against the PRD structure that the team itself uses.